A board-game café chain has a rules-helper agent that remembers house variants. Its developer is porting the Terraform files from the Claude API to Claude Managed Agents on Amazon Bedrock and asks two things: do the resource names carry over, and what does teardown remove?

On Bedrock, the Anthropic Terraform provider has separate types, each with data sources and each calling a beta API:

| Resource | `terraform destroy` | 
| --- | --- |
| `anthropic_beta_bedrock_agent` | Archives it permanently |
| `anthropic_beta_bedrock_memory_store` | Deletes it |
| `anthropic_beta_bedrock_memory` | Deletes it |

She rewrites her blocks with these names and sets `workspace_id` in the provider block, where it names an Amazon Bedrock project. Agents and memory stores have `deletion_protection`, which defaults to `true` and makes the provider stop with an error rather than destroy or replace them. Removing either one takes an earlier apply that turns protection off.